**Q: How much AI traffic does Richpanel handle?**

Richpanel, which describes itself as an AI-native helpdesk, reported figures for one period in its Claude marketplace listing. In the 90 days through October 5, 2026, it processed more than 700 billion tokens, 735 billion by its more specific count, across 12.6 million AI conversations. Tokens are the units of text that a language model processes. The numbers are Richpanel's own and describe that 90-day window. Richpanel says the data is public on its AI model leaderboard for customer support and its customer support benchmark.